A custom skill in Claude Cowork can be made from a task you've just finished. Tell Claude your rules for the task, such as your email tone and branded deck layout, and then prompt it, for example:

```
Make what we've done in this task so far into a skill called /offer-package.
```

Review the resulting skill, and save it if Claude hasn't already. It runs with your standards from then on.